Contractors at a media agency keep getting blocked in Claude Code by mid-afternoon. Hana, the new IT lead, discovers a $100-per-day ceiling that her predecessor created long ago, and she had assumed such old rules would expire.

On the Claude apps gateway, configured spend caps and pooled budgets are stored in the `spend_limits` table, and they stay there until someone deletes them through the admin API. The hourly sweep ages out spend, audit and identity rows, but this table has no time-based window. A developer who passes a cap receives `429` responses.

Hana has two options. She can remove the cap:

```
DELETE /v1/organizations/spend_limits/{id}
```

Or she can update it by sending a `POST` to `/v1/organizations/spend_limits` with `scope`, `amount` and `period`, where `amount` is a whole-number string of USD cents.